**Q: I'm pretty new to this, sorry if it's basic. If Claude's web search fails when I'm using the Messages API, what kinds of error codes could I end up seeing?**

There are six. The Claude Messages API defines them in a type called `WebSearchToolResultErrorCode`, the error code for a web search tool result. Its possible values are these strings:

- `"invalid_tool_input"`
- `"unavailable"`
- `"max_uses_exceeded"`
- `"too_many_requests"`
- `"query_too_long"`
- `"request_too_large"`

Those six make up the complete set for web search. Web fetch is a different tool with its own type, `WebFetchToolResultErrorCode`, which has ten possible values, so the two lists aren't interchangeable.